A terminal user of Claude Code v2.1.242 or later may find that the option to sign in to the Claude Console without an API key is missing until a sign-in fails and they retry from the error screen. Three conditions together produce this behavior: the sign-in happens in the terminal, no settings file sets `forceLoginOrgUUID`, and `forceLoginMethod` has the value `"console"`.